EasyPost is a plugin listed in the Claude marketplace. It connects a user's EasyPost account so that the user can manage shipping from Claude. The plugin's tagline is "Make smarter shipping decisions, instantly." Its listing offers an "Add to Claude" link and names the tools that the plugin provides, among them `create_shipment`, `buy_shipment` and `get_tracker`.